**`sandbox_egress_restricted`**

`sandbox_egress_restricted` is an error code that the beta Claude API method Add Workspace To Service Account (`POST /v1/organizations/service_accounts/{service_account_id}/workspaces`) can return. It comes with HTTP status 403 and appears in the response body as the value of `error.details.error_code`. The method can also return the general HTTP errors that any Claude API method may produce.